While building an internal dashboard, a backend developer needs a detail page that looks up one specific revision of a skill her team keeps on the Claude platform. She already knows which skill and which revision she wants. The beta Skills API provides Get Skill Version for retrieving a single version, using `GET` with both identifiers in the path:

```
GET /v1/skills/{skill_id}/versions/{version}
```

Here `{skill_id}` names the skill and `{version}` names the version. Two neighbouring paths do other jobs. Dropping `{version}` turns the request into List Skill Versions, and adding `/content` to the end turns it into Download Skill Version Content, which returns the version's content as a zip archive. Her detail page calls the path shown above.